A developer looking for a latency setting in a Claude application's code may find that the code does not control it. One explanation is the platform, since the set of available latency levers (changes that can cut the wait) varies by platform. Another is that the project runs on a framework that fixes many of those levers and leaves the code only some of them. The Agent SDK and Managed Agents are two such frameworks.